A Code session in Claude Desktop on 3P can get usage tags (beta cost labels) from a project, depending on where it runs. On the user's computer, in a folder that belongs to one project with tags, the session's telemetry also carries that project's attribute, such as `claude.project.client`. An archived project gives no tags. A Code session over SSH or in WSL gets only its own tags, and tagging those sessions needs Claude Desktop 19.28495.1 or later.